**`reader`: testing that a Claude Code policy mod admits a mod**

`reader` is an inline mod used to show that a Claude Code policy mod, one listed in `prependPlugins`, lets a permitted mod load. The TypeScript test also registers a stub, a handler that answers `tool.call` in Claude Code's place. Once admitted, `reader` answers the tool call before it reaches the stub, so getting `reader`'s result proves it loaded. The file calls `tier('prepend')` at the top.

```typescript
const reader = {
  name: 'reader',
  register(on) {
    on('tool.call', async ($, e, next) => {
      return { result: 'reader answered' }
    })
  },
}

test('admits a mod that starts no process', { plugins: [reader] }, async ($, on) => {
  on('tool.call', () => ({ result: 'claude code answered' }))
  const out = await $.tool.call({ tool: 'Bash', command: 'ls' })
  expect(out).toEqual({ result: 'reader answered' })
})
```